**Do the sub-agents in the Apple earnings cookbook recipe only copy figures out, or do they work anything out themselves?**

At least one derived metric was calculated, with the arithmetic shown. In the sample output of the Claude Cookbook recipe "Using Haiku as a sub-agent", the Claude Haiku 5.5 sub-agent handling Apple's Q3 FY2023 statement reported gross margin as a percentage under "Supplementary Context". It stated the formula first and then filled in the figures, which are in millions of dollars:

```text
Gross margin = (Total net sales − Total cost of sales) / Total net sales

Q3 FY2023: ($81,797 − $45,384) / $81,797 = 44.5%
Q3 FY2022: ($82,959 − $47,074) / $82,959 = 43.3%
```

Because the inputs are written out, a reader can recompute the 44.5% result directly.